Reading a final result in the TypeScript Agent SDK starts with a check on `subtype`, because some fields exist on just one side. A `"success"` result has the `result` string and may have `structured_output` and `deferred_tool_use`, an `{ id, name, input }` object. A result with an error subtype has the `errors` string array and may have `startup_failure_reason`. Neither group appears on the opposite arm of `SDKResultMessage`.

```typescript
import { query } from "@anthropic-ai/claude-agent-sdk";

for await (const message of query({ prompt: "Hello" })) {
  if (message.type !== "result") continue;
  if (message.subtype === "success") console.log(message.result);
  else console.error(message.errors);
}
```